**Why `openai-agents` is pinned to 0.9.3, and why two keys are needed**

Frequent API changes in the pre-1.0 `openai-agents` package mean that `Agent`, `Runner` and `@function_tool` signatures need checking again after any version bump, which explains the pin in this Python install command:

```
pip install "openai-agents==0.9.3" claude-agent-sdk python-dotenv
```

Two keys, `ANTHROPIC_API_KEY` and `OPENAI_API_KEY`, belong in `.env`, since the OpenAI Agents SDK and the Claude Agent SDK are each run live. This setup comes from the Claude Cookbook notebook "Migrating from the OpenAI Agents SDK", published March 9, 2026.